**Decision guide: can this Claude deployment attribute traffic to an end customer?**

Attribution means tying API usage to a user profile, the `uprof_` record you create for each end customer, by sending its ID in the `anthropic-user-profile-id` header. What you do depends on how you run Claude.

**You build on Claude Managed Agents.** Attribution isn't available through the header. Sessions ignore it, so their usage is tied to no end customer. Contact your account team if you serve end customers this way.

**You use the Claude Agent SDK or Claude Code.** Attribution works through a custom header named `anthropic-user-profile-id`. Two constraints shape the architecture:

- A custom header covers the entire process. Serving several customers means one process per customer.
- The credential has to come from the organization that created the profile. A claude.ai login is the wrong choice.

If those tools run against Amazon Bedrock, this method doesn't apply, and your account team is the place to start.

**Your traffic spans two of your organizations, outside Microsoft Foundry.** Suppose profiles live in a Claude API organization while some requests leave from one on Claude Platform on AWS. The ID check fails with a `400` because request and profile come from different organizations, regardless of common ownership. Your Anthropic account team can have one organization share its profiles with the other.

**You deploy on Microsoft Foundry, hosted on Anthropic.** Here the question is linkage. The organization that holds the Foundry resource must be linked to the one that created the profile. Without the link, requests fail with a `400` of type `invalid_request_error`.